**Most of my app's users already have Claude accounts. It seems silly to make them create yet another login. Does Anthropic have something for this?**

Yes, the feature is called signing in with Claude. Anthropic launched support for it in beta on December 16, 2026. It let your users sign up or sign in with their Claude account, so it covers both new registrations and returning users. It applied to three kinds of product: a connector, an app, or a website. As of the same date, you could create the sign-in app in the Claude Console without requesting access. The feature launched as a beta, so account for that status in your planning.